After you run an analysis with Claude Science in Claude, the chat may contain a figure, a table or some other file that Claude made from that analysis. Should one of them be in the wrong file format for your purpose, request the format you want from Claude. The name for these files that Claude makes and sends is artifacts.